The Long-Horizon Coding Agent Demo, Anthropic's archived agent that builds full-stack apps from GitHub issues, has three layers of testing. The first is a set of end-to-end Playwright smoke tests for the harness, the system that runs the agent. The second is the tests of the generated app, which the agent writes itself as part of building it. The third is CDK infrastructure tests, also generated by the agent. Tests written by the agent go into the generated app on the `agent-runtime` branch and are not committed to the harness repository.